**`@beta_tool`, `tool_runner()` and `until_done()` in a traced loop**

`@beta_tool`, imported with `from anthropic import beta_tool`, marks a Python function as a tool for the Claude Python SDK's tool runner. Pass the function in `tools` to `client.beta.messages.tool_runner()`, then call `runner.until_done()` to get the final message. Running both inside `tracer.start_as_current_span(...)`, where `tracer` is your OpenTelemetry tracer, places the SDK's spans (in beta) under your own span.

```python
import json
from anthropic import beta_tool

@beta_tool
def get_weather(city: str) -> str:
    """Get the current weather for a city."""
    return json.dumps({"city": city, "temp_c": 18, "conditions": "fog"})

with tracer.start_as_current_span("weather_question"):
    runner = client.beta.messages.tool_runner(
        model="claude-sonnet-5-5",
        max_tokens=500,
        tools=[get_weather],
        messages=[{"role": "user", "content": "Weather in San Francisco? One sentence."}],
    )
    final = runner.until_done()
```